# Reading a Credential Object from the Claude Tag API

A Bundle credential is a stored secret that Claude Tag applies to Claude's requests to chosen hosts. The Claude Tag API, in beta for Claude Enterprise organizations only, returns credential objects from several requests. `POST /credentials` and `POST /credentials/{credential_id}` return the credential that they added or updated, `GET /credentials/{credential_id}` returns a single one, and `GET /credentials` returns a paginated list. The exception is `DELETE /credentials/{credential_id}`, which returns the deleted credential's ID in `bundle_credential_id`.

A returned credential echoes the fields of the add request: `display_name`, `allowed_hosts`, `path_prefixes`, and `auth`. The `auth` object comes back without its secret fields. A `bearer` credential's headers keep their `name` but lose their `value`. For a `basic` credential, both `username` and `password` are omitted. A `gcp_service_account_key` credential omits `key`, while `scope` is not secret and remains.

The response carries further fields that describe the credential:

- `type` is always the string `bundle_credential`.
- `id` identifies the credential and begins with `apc_`.
- `bundle_id` names the Bundle that owns it.
- `read_only` is a Boolean that is `true` for a read-only credential.
- `created_at` and `updated_at` are RFC 3339 timestamps for when it was added and last changed.
- `last_used_at` is an RFC 3339 timestamp for its most recent use.

Code that reads `last_used_at` has two cases to handle. Until the credential is used for the first time, the value is `null`, which the Python SDK represents as `None` and the Go SDK as `time.Time{}`. After that, the timestamp can trail the latest use, so an older value doesn't prove that the credential has been idle since then.